Halfway through writing her own functions for running shell commands and editing files, a developer at a sheet-music publisher stops to ask whether this is necessary. Her engraving agent is moving from an Anthropic-run container to the publisher's server.

In Claude Managed Agents, the origin of the built-in tools depends on the environment type. A `cloud` environment provides them via `agent_toolset_20260401`. In a `self_hosted` environment they are supplied by the worker, the process on her server that executes tool calls.

She doesn't have to hand-write them, because three ready sources exist: the default set of `EnvironmentWorker`, `beta_agent_toolset(env)`, and the fixed set of the `ant` CLI worker. `EnvironmentWorker` is available in the Python, TypeScript and Go SDKs only, and the pre-built workers don't support Claude Models on Google Cloud (Anthropic managed). `web_search` and `web_fetch` still run on Anthropic's servers.